A team that built its product on the Haiku model from October 15, 2025 can keep sending requests to it, since that model remains available. The team should still consider moving, because a newer model, Claude Haiku 5.5, is now the current member of the Haiku line. The older model in this situation is Claude Haiku 4.5, a legacy model whose status on Claude Platform reads Active (legacy).